**My team lives in Notion, and our designer prefers Canva. Can the restock skill in Anthropic's Small Business plugin put the reorder plan there, and what happens if the connection isn't set up?**

Yes, when the owner's stored output preference says so. For a docx, md, notion or canva preference, the restock skill tells Claude to deliver the same reorder plan in that form:

- **docx or md:** a DOCX or markdown file.
- **notion:** a Notion page created via the connector, in a named destination, never overwriting.
- **canva:** a Canva Doc created via the Canva connector, as a new design each run, named with the date, with tables turned into lists.

If Notion or Canva is not connected, Claude is told to fall back to the visual artifact, the default HTML page, and to say that the missing connection is why.